**`claude plugin list --json`, `errors`, and `errorDetails`**

`claude plugin list --json` exposes Claude Code plugin dependency errors in machine-readable form:

```shell
claude plugin list --json
```

A plugin with problems carries an `errors` field holding the messages and an `errorDetails` field with a `type` for each. The type `dependency-unsatisfied` covers a dependency that is not installed (including the `@synced` case, where a same-named claude.ai plugin doesn't meet it) or is disabled. The type `dependency-version-unsatisfied` covers an installed dependency outside the declared version range.